On the Claude Team plan, the Agent SDK monthly credit depends on seat type. A member on a Standard seat can claim $20 per month, and a member on a Premium seat can claim $100. The credit, available starting June 15, 2026, pays only for Claude Agent SDK usage. Each eligible team member claims their own amount, which can't be pooled with that of teammates.